On Monday morning, the sales director at a packaging manufacturer gets two messages. A software vendor says to sign the new contract by month's end or lose the service, and her largest buyer says it will walk away if the price stays where it is. She wants to know whether one tool suits both problems.

Both match situations named in the description of `what-if-the-tactician-built-this`, the skill included in the Claude marketplace plugin What If the Tactician Built This by Lex from SigmaStudioz. The description says to load the skill for "a renewal ultimatum," which fits the vendor's message, and for a major customer threatening to leave over price, which fits the buyer's. The skill's general purpose covers both as well: negotiation strategy when the other party can respond and a deadline constrains the next move.